**Canonical URI of an MCP server**

The canonical URI of a Model Context Protocol (MCP) server is the resource identifier specified in RFC 8707 Section 2. It aligns with the `resource` parameter in RFC 9728, OAuth 2.0 Protected Resource Metadata. Clients put this URI in the `resource` parameter of their authorization and token requests. Version 2026-07-28 of the MCP authorization specification adds that a client SHOULD provide the most specific URI it can for the server it intends to access, following RFC 8707's guidance.